**On Claude Fable 5.1 we left `prefix_mismatch_behavior` unset and just logged mismatches. Can we do the same on Fable 5.2?**

You can't. Claude Fable 5.2 and Claude Mythos 5.2 enforce the preserved-thinking prefix check, which verifies that history before a replayed `thinking` block is unchanged, on every account. On Claude Fable 5.1 a 400 is possible but not certain. On the 5.2 models an edited history returns a 400 in `"error"` mode and also with the field unset, with or without the beta header; this was observed on the Claude API with Claude Fable 5.2 on 2026-11-25. The record-only mode you relied on, where an unset field yields `thinking_mismatch_allowed` entries, is not available on either model.